Rafael, a mobile developer, uses Claude Fable 5.1 in Claude Code. He would like more effort for a tricky concurrency bug and less for renaming files, but he picks one level in the morning and never touches it. He had learned that switching partway through invalidated the prompt cache, the stored prompt content that later requests can reuse.

That habit dates from before Claude Code 2.1.260. The release of September 3, 2026 improved `/effort` on Claude Fable 5.1 so that changing effort mid-session no longer invalidates the prompt cache. Rafael can run the command whenever the task changes:

```
/effort
```

The improvement was reported for Claude Fable 5.1 specifically, so he shouldn't assume the same on another model. If he does see a cache miss, `/cost` gained a likely cause for misses in the same release.